**Reading and then changing a single issuer**

Mei maintains automation scripts for a university research lab that uses Claude. One identity issuer in the lab's organization needs a change, and she wants to look at that one record first and then modify it.

The Claude platform's beta organization API addresses a single federation issuer by placing its ID in the path. Two operations share that path:

```
GET  /v1/organizations/federation_issuers/{federation_issuer_id}
POST /v1/organizations/federation_issuers/{federation_issuer_id}
```

Get Federation Issuer is the **GET** request, and Update Federation Issuer is the **POST** request. Mei substitutes the issuer's ID for `{federation_issuer_id}`, reads the issuer with GET, and sends her change with POST to the same path.

Both requests require an OAuth access token with the `org:admin` scope, obtained from `ant auth login --scope org:admin` or a workload identity federation rule. An Admin API key is not accepted for either one.